**The six environment variables of the Zoom iOS Meeting SDK reference**

Anthropic's GitHub repository anthropics/knowledge-work-plugins contains a partner-built Zoom plugin, a Claude plugin for planning, building and debugging Zoom integrations. Among its reference files is a short table of environment variables for the Zoom iOS Meeting SDK. It lists six of them: `ZOOM_SDK_KEY`, `ZOOM_SDK_SECRET`, `ZOOM_MEETING_NUMBER`, `ZOOM_MEETING_PASSWORD`, `ZOOM_ROLE` and `ZOOM_ZAK`. For each one, the table records whether it is required, what it is for and where its value can be found.

Three of the six are marked required without any condition. `ZOOM_SDK_KEY` is the SDK signing identity, and `ZOOM_SDK_SECRET` is the server-side signing secret. Both are found in the same place, Zoom Marketplace -> Meeting SDK app -> App Credentials. A note beneath the table says to keep secrets server-side only, which agrees with the table's description of the secret as server-side.

The third unconditional variable, `ZOOM_ROLE`, differs from the first two in origin. It sets the signature role, where `0` stands for an attendee and `1` stands for a host. The table names no Zoom page or API for it: the value comes from the app's own business logic.

The other three variables are tied to a situation. The required column reads "Join/start" for `ZOOM_MEETING_NUMBER`, "Conditional" for `ZOOM_MEETING_PASSWORD` and "Host start" for `ZOOM_ZAK`.